**Ran my agent on one machine, called `list_sessions()` on another, and the conversations aren't there. Don't Claude Agent SDK sessions follow me between hosts?**

Not on their own. Claude Agent SDK session transcripts live on the local disk, under `~/.claude/projects/`, and the session management functions are file operations on that directory. A second machine lists the transcripts on its own disk.

There are two ways to share sessions across machines. One is to sync the transcript files between the hosts. The other is to index session IDs and messages into a store of your own. For the second route in Python (`claude-agent-sdk` v0.1.51 or later), `list_sessions()` gives you the IDs and `get_session_messages()` gives you each conversation's messages.